**With three MCP servers attached, should I expect one combined tool listing or several? What's inside?**

Expect separate blocks. Under the MCP connector's `mcp-client-2026-09-15` or `mcp-client-2026-11-21` beta header, a Claude Messages API response begins with one `mcp_tool_listing` block for every server that the API asked for its tools while producing that response. If it asked all three, you get three; a server that it did not ask has no block. Each block records the tools that one server returned:

```json
{
  "type": "mcp_tool_listing",
  "mcp_server_name": "example-mcp",
  "tools": [
    {
      "name": "echo",
      "description": "Returns the text it receives.",
      "input_schema": {
        "type": "object",
        "properties": { "text": { "type": "string" } },
        "required": ["text"]
      }
    }
  ]
}
```

Use `mcp_server_name` to tell the blocks apart.